Serving end customers from an AWS account or Google Cloud project determines how a platform describes it to Anthropic. While a cloud account link for user profiles (the records that identify those customers on Claude requests) is being verified, the Verification Portal might ask about the purpose of the account or project. The platform may have to go through Anthropic support to change its response afterward. Where the account or project handles end customers, the option to pick is **Customer use**.